`--raw-output` tells the `ant` CLI, the command-line tool for the Claude API, to print a transformed value without quotes. It works on successful results, next to `--transform id` or `--transform 'content.0.text'`, and on errors, next to `--transform-error`. With an ID that no agent has:

```bash
ant beta:agents retrieve --agent-id agent_011CZZVDfwpymJkThABEftc3 \
  --transform-error error.message --raw-output
```

```text
GET "https://api.anthropic.com/v1/agents/agent_011CZZVDfwpymJkThABEftc3": 404 Not Found
Agent not found.
```

The message appears unquoted, after the request line.